Test-split files of three kinds (transcripts, artifacts and judge explanations) are closed to the session that proposes changes in an eval hillclimb, the repeated cycle of changing a Claude app and scoring it on an eval. The test split is the held-out portion of the cases. The session never opens, quotes or embeds any of these files, and a results page built beyond `report.html` carries a link to the file in their place.